`urlPolicy` is your check on the address of each `navigate` call in the Anthropic TypeScript SDK's beta browser toolset, `browser_toolset_20260801`. Its type is `(ctx, url) => void`, and throwing an exception from it refuses the call. If the option is left unset, `navigate` is not checked at all. The SDK ships no URL policy, so `examplePolicy` in this snippet is your own function, as is the driver `MyBrowser`.

```ts
const browser = new MyBrowser(backend, { urlPolicy: examplePolicy(['example.com', 'iana.org']) });
```